A QA engineer launches a test bot from a script and needs proof that it landed in the right session under the right name and role. The Linux Video SDK session-join example in the Zoom plugin (GitHub repository anthropics/knowledge-work-plugins) prints this inside `BotDelegate::onSessionJoin()`, the callback for a successful join. It asks the SDK object `video_sdk_obj` for an `IZoomVideoSDKSession*`, checks it for null, and prints the session name and ID. Next, `getMyself()` returns the local user, whose name and host status are printed.

```cpp
IZoomVideoSDKSession* session = video_sdk_obj->getSessionInfo();
if (session) {
    printf("  Session Name: %s\n", session->getSessionName());
    printf("  Session ID: %s\n", session->getSessionID());
    IZoomVideoSDKUser* myself = session->getMyself();
    if (myself) {
        printf("  My Name: %s\n", myself->getUserName());
        printf("  Is Host: %s\n", myself->isHost() ? "Yes" : "No");
    }
}
```

The example warns that `onSessionJoin` never fires unless the program runs a GLib main loop, so an empty log can mean that loop is missing.